Besides its quickstart and Claude chatbot samples, the Zoom plugin's `build-zoom-team-chat-app` skill lists three more repositories from Zoom's GitHub organization. `zoom/unsplash-chatbot` is an image search bot. `zoom/zoom-erp-chatbot-sample`, labelled ERP Chatbot, shows enterprise ERP integration. `zoom/task-manager-sample`, labelled Task Manager, is a full CRUD (create, read, update, delete) app. The skill is part of the partner-built Zoom plugin in Anthropic's `knowledge-work-plugins` repository.